**We relay Claude's stream events straight to another service and never look at the finished message. Memory is tight. Which streaming call in the TypeScript SDK fits?**

Choose `client.messages.create({ ..., stream: true })`. In the Anthropic TypeScript SDK, that call returns only an async iterable of the events in the stream. It does not build up a final message object, and so it uses less memory than the helper `client.messages.stream(...)`.

The helper suits a different need. `client.messages.stream(...)` adds event handlers such as `.on("text", ...)` and accumulates the response, which you retrieve with `await stream.finalMessage()`. A relay that forwards each event uses neither feature. If you later want handlers or an accumulated final message, switch to `client.messages.stream(...)`.